A company that wants Anthropic not to store its inputs and outputs needs two things: it must be a Claude Platform (Claude API) customer or a Claude Code for Enterprise customer, and Anthropic must approve the arrangement. What it then holds is a zero data retention (ZDR) arrangement. Not every customer of these products has one; it is available to some of them. Even with approval, data may be stored where legal compliance or combating misuse or harm requires it.